**`Invalid params for ui/download-file`**

`Invalid params for ui/download-file` is text found in the error message when an MCP App, an MCP server's interactive UI inside Claude, sends a malformed request through `app.downloadFile` (`@modelcontextprotocol/ext-apps` 1.1.2 or later). The promise rejects instead of returning a result. Causes include an item with no `uri` and a `blob` (the field for binary data) that isn't standard base64. This TypeScript request has both parts in order:

```ts
await app.downloadFile({
  contents: [
    { type: "resource", resource: { uri: "file:///hello.txt", mimeType: "text/plain", blob: "aGVsbG8=" } }
  ]
});
```